**Q: Someone told me Claude Code will soon filter out or attribute output that matches public code. When is that shipping?**

That isn't planned at present. Public code filtering and attribution capabilities are not currently on the Claude Code roadmap, so there is no release to wait for. Anthropic is aware that the gap is a blocker for scaling Claude Code to more users and is looking into solutions.

Some customers use BlackDuck for code scanning. Feedback on BlackDuck has been mixed in two areas, its cost and its false positives, so weigh both if you evaluate it for use alongside Claude Code.